No built-in tool has to be switched on individually when a developer creates an agent in the Claude Managed Agents beta. Shell commands, file reading, writing and editing, glob and regex search, URL fetching and web search all arrive enabled together, though an agent on Amazon Bedrock has no web fetch or web search tool available. Tools are then removed by opting out. The `type` value that brings in this whole set is `agent_toolset_20260401`, as in this entry, which opts out of one tool:

```json
{
  "type": "agent_toolset_20260401",
  "configs": [
    { "name": "web_search", "enabled": false }
  ]
}
```